**Q: In claude-for-msft-365-install, are there separate commands for the manifest XML and the Azure consent link? I believe so, but I want to check.**

There are, one for each. `/claude-for-msft-365-install:manifest` generates the customized manifest XML for the Claude Office add-in. `/claude-for-msft-365-install:consent` produces the Azure admin consent URL for the add-in's app registration. Both belong to the plugin in Anthropic's anthropics/financial-services repository that configures the add-in to call your own cloud instead of Anthropic's API. The interactive wizard, `/claude-for-msft-365-install:setup`, also covers admin consent and writes the manifest, alongside provisioning cloud resources. The `manifest` and `consent` commands are the ones dedicated to those two individual outputs.